A help-desk technician at an architecture firm is asked who has access to a Plugin that the staff call by a nickname. She has the Claude API address for the lookup open and is unsure what to type in the gap in the middle of the URL.

That gap is the `plugin_id` path parameter of List Plugin Shares, part of the Plugins API for Claude Enterprise organizations. It takes the Plugin's ID, a string prefixed `plugin_`, not its name. An example ID is `plugin_01JyHfbRkZvD1gW7oTqXc3Ne`, which gives this path:

```
GET /v1/organizations/plugins/plugin_01JyHfbRkZvD1gW7oTqXc3Ne/shares
```

Each share in the response repeats the ID in its own `plugin_id` field, so she can confirm she looked up the right Plugin. The ID must belong to a member-owned Plugin, since the path returns 404 for an organization-owned one.